**Does each utility script in an Agent Skill need paragraphs of explanation? Show me what a finished entry looks like.**

A short entry can do the job. In an example PDF form Skill, the `fill_form.py` script gets a one-line purpose and the command that runs it:

````markdown
**fill_form.py**: Apply field values to PDF

```bash
python scripts/fill_form.py input.pdf fields.json output.pdf
```
````

The purpose line, "Apply field values to PDF", says what the script is for. The command gives the script's path with forward slashes and its three arguments in order: `input.pdf`, `fields.json` and `output.pdf`. In that Skill, the entry sits under a "Utility scripts" heading next to entries for `analyze_form.py` and `validate_boxes.py`.